"Virtual Agent Campaign Web and Mobile Wrapper" is a use case included in the Zoom plugin, a partner-built Claude plugin kept in the GitHub repository anthropics/knowledge-work-plugins. The plugin helps with planning, building and debugging Zoom integrations. This particular use case describes a flow for teams that want a single Zoom Virtual Agent campaign strategy to cover both their website and their native mobile wrappers, meaning Android or iOS apps that load the campaign inside a WebView container.